A solo developer juggling a failed review, some unfinished items and helpers still working in the background has lost track of what deserves attention first. A long status report would not help, because she needs a single next step.

Abo Fles, a plugin in the Claude marketplace, answers with its `/guide` command.

```
/guide
```

The command says what to do next in one prioritised line. It draws that line from three inputs: the ledger, the work memo and the context size. The matters it covers include an open FAIL (the plugin's reviewers return PASS or FAIL), an unasked question, owner decisions and open items, escalation, old saved items and background agents. Her failed review and her background helpers are both on that list, so `/guide` can weigh them and return one line.